One Haiku, three Sonnet, four Opus, and three Fable models add up to 11 choices for an agent that must keep conversing during long tool calls on Claude Platform on AWS. In full, they are Claude Haiku 5.5, Claude Sonnet 5, Claude Sonnet 5.5, Claude Sonnet 5.6, Claude Opus 4.8, Claude Opus 5, Claude Opus 5.5, Claude Opus 5.6, Claude Fable 5, Claude Fable 5.1, and Claude Fable 5.2. This is that platform's support list for async tools in Claude Managed Agents, which is in beta there.